**I found two `bash.exe` files under my Git install while fixing the Ralph Loop plugin on Windows. I'm guessing the one in `Git/bin` is the one I want?**

Correct. The README of the Ralph Loop plugin for Claude Code says to use `Git/bin/bash.exe`, which is the wrapper with the proper PATH. It warns against `Git/usr/bin/bash.exe`, which is raw MinGW bash without utilities in PATH. The choice comes up when you point the plugin's Stop hook, the bash script that blocks Claude's exit and repeats the prompt, at Git Bash so that it doesn't run under WSL bash. The line for the cached plugin's `hooks/hooks.json` uses the wrapper:

```json
"command": "\"C:/Program Files/Git/bin/bash.exe\" ${CLAUDE_PLUGIN_ROOT}/hooks/stop-hook.sh"
```